**Testing a telemetry destination from Go**

To test an organization's telemetry destination, a program sends POST to the destination's path with `/test` appended: /v1/organizations/telemetry_destinations/{destination_id}/test. Although the request is a POST, Anthropic's Go SDK asks for no body or params struct here, only the context and the destination's ID. The answer has its own type, `*anthropic.TelemetryDestinationTestResponse`, rather than `*anthropic.TelemetryDestination`. This operation is named `Test` and sits under `client.Organization.TelemetryDestinations`.

```go
client.Organization.TelemetryDestinations.Test(ctx context.Context, destinationID string) (*anthropic.TelemetryDestinationTestResponse, error)
```